Delegating to Agents is a plugin listed in the Claude marketplace. It is meant for handing bounded work, meaning a task with defined limits, to another AI agent that runs as a command-line interface (CLI) or a terminal user interface (TUI). Its listing names five such agents: Codex, Cursor, Pi, Claude Code and Hermes.